After a grading cycle, an outcome-oriented session in Claude Managed Agents (beta) may keep working or may go `idle`, and the `result` on `span.outcome_evaluation_end` tells which. Continued work, in the form of a new iteration cycle by the agent, follows `needs_revision`. A transition to `idle` follows `satisfied` or `failed`. The session also reaches `idle` when iterations are exhausted, though only after one final acknowledgment turn, and no further evaluation runs; that case is reported as `max_iterations_reached`.